graph.dazzer.io is the address reached by the connection that ships with the Dazzer plugin for Claude. In the plugin's marketplace listing, under "What's included", that connection carries the same name as the plugin: Dazzer. Linking an AI to Dazzer is what gives it access to a memory shared between a user and their team's AI tools, after the user signs in with a Dazzer account.